**From human prose to checkable rules**

Policy, legal and brand teams write for people, while enforcement needs conditions that a program can test. In the Claude Cookbook content moderation guide, a compiler stage powered by Claude bridges that gap. It takes every numbered clause and produces at least one rule expressed over the typed fields of the extraction schema. A clause that those fields can't express is reported openly instead of being dropped. The guide demonstrates this on a made-up ad policy for Northwind Media Network, which illustrates the pattern only and is no basis for compliance decisions.